**Three other lawyers on my team review NDAs. Can they use the nda-first-review skill I saved in Claude, or does each of them have to build their own?**

They can use yours if you are on a Team or Enterprise plan, unless skill sharing is off for your organization. A skill packages your process, so once you share `nda-first-review` with the other reviewers, they can run it on their own NDAs and get reviews in the same format as yours. Each reviewer turns the shared skill on and types `/nda-first-review` to run it. Shared skills are view-only for the people who receive them.